**What to do before January 6, 2027 (Claude Desktop on 3P)**

January 6, 2027 is the earliest date on which a third-party (3P) Claude Desktop deployment can lose an implicit block. Until then, one server in `managedMcpServers` is enough to stop the MCP servers that repositories and users define in Claude Code files. Administrators have two steps to complete ahead of that date, in order. First, bring every device to version 19.56994.0 or newer. Second, set the explicit key, `strictPluginOnlyCustomization`, to `["mcp"]`. Claude Code managed settings usually override that key unless `parentSettingsBehavior: merge` is in place.

```json
{"strictPluginOnlyCustomization": ["mcp"]}
```